**A `base_url` refused at config load**

If a gateway rejects an upstream's `base_url` while loading its configuration, the value may name a metadata hostname or a blocked address. Claude apps gateway applies this load-time test to upstreams whose provider is something other than `provider: anthropic`. The protection is narrower than the full SSRF (server-side request forgery) guard: once the config is accepted, connections are made by the provider's SDK, and the guard's DNS check doesn't run on them.